**Questions and answers on "Optimize code performance quickly"**

"Optimize code performance quickly" is an article that Anthropic published on October 6, 2025, about using Claude.ai (a web interface) and Claude Code (an agentic terminal coding tool) for performance work.

*What limitation does it see in profiling tools?*
Chrome DevTools, New Relic, and Datadog let developers examine flame graphs, which chart the time taken by function calls, and CPU hotspots. According to the article, these views reveal where time goes but leave unexplained why the code is inefficient.

*Does a better algorithm always bring a large speedup?*
No. Moving from an O(n²) algorithm, whose work grows with the square of the input size, to an O(n) one, whose work grows in proportion to it, makes minimal difference with small datasets. The article says the dramatic gains appear with large datasets.

*For which changes does the terminal matter?*
The article describes Claude Code's terminal integration as essential for implementing optimizations that touch database schemas, API contracts, or caching layers.

*Which customer does it cite?*
It cites Ramp, which it says uses Claude Code to accelerate delivery across hundreds of services. The results reported were an 80% reduction in incident triage time, 50% weekly active usage across engineering teams, and 1M+ lines of AI-suggested code in 30 days.

*Who is quoted?*
Austin Ray, a Senior Software Engineer at Ramp, is quoted: "When we discovered Claude Code, our teams immediately recognized its potential and integrated it into our workflows."